Developers who want Claude Code to run iterative, self-referential AI development loops, in which an agent is handed one prompt again and again until the task is finished, can find a plugin for this among Anthropic's own plugins. The method is known as the Ralph Wiggum technique, and the plugin that implements it is called Ralph Loop. Its folder is `plugins/ralph-loop` in the GitHub repository `anthropics/claude-plugins-official`.